**`effortLevel` in Claude Code**

`effortLevel` sets a default effort level, the amount of reasoning a model applies, for models that have no saved level of their own. Lower levels run faster and cheaper on straightforward tasks, while higher levels reason more deeply on complex problems. The key is unset by default and can go in user, project, local or managed settings. One exception: in `~/.claude/settings.json`, Claude Code ignores it for Opus 5.5, Sonnet 5.5, Haiku 5.5, Fable 5.2 and newer models.

```json
{
  "effortLevel": "xhigh"
}
```